**I got `storage_capacity_reached` while creating a workspace. I assume our own bucket is full and we need to free up space?**

The limit this code reports is on Anthropic's side. The Claude API's beta Create Workspace endpoint (`POST /v1/organizations/workspaces`) returns `storage_capacity_reached` with HTTP 400 when Anthropic has no room for this External Storage at the moment. External Storage is the customer's own storage, where a Workspace's retained inference data or transcript copies can be sent.

The remedy is to contact your Anthropic account team. You can confirm that this is the error you're facing by reading `error.details.error_code` in the response body.